A Slack user who has never linked a Claude account is not a member of any RBAC (role-based access control) group. For that reason, a Claude Enterprise organization that filters `GET /v1/organizations/analytics/summaries` (Get Activity Summaries, `read:analytics` scope) with `filter[]=rbac_group_id:{id}` gets no Claude Tag numbers. A null also appears on days with no measured value and on requests for which Claude Tag data cannot be read. The fields affected are `claude_tag_daily_active_user_count`, `claude_tag_weekly_active_user_count` and `claude_tag_monthly_active_user_count`.